**My Claude plugin lists a remote MCP server in `.mcp.json`. I told my team it connects by itself once they install the plugin on claude.ai. Was I wrong?**

For claude.ai, yes, there's another step. On claude.ai and in Cowork, the server entry shows up under **Connectors** on the plugin's page. Each user adds or connects it there and signs in through your server's OAuth flow, and it works once they've done so. One teammate connecting it doesn't cover the others, since this happens per user.

Claude Code is the app that matches what you described: it loads the remote MCP server along with the plugin. Tell your claude.ai and Cowork users to open the plugin's page, find the server under **Connectors**, and connect it.